Language models operate on small individual units of text, and those units differ in size. Some match entire words, some match parts of words or single characters, and with Unicode some match bytes. How many characters one unit covers in Claude changes with the model and with the language. These smallest units of a language model are called tokens.